When a Claude Code desktop app session is local, in WSL or over SSH, adjusting auto mode's classifier rules means opening a file. The file is `~/.claude/settings.json` on whichever machine or WSL distribution is running the session, and the part to change is its `autoMode` block. For an SSH session, that is the machine on which the session runs. Hand editing is needed because the desktop app's `/permissions` omits the **Auto mode** tab that the CLI provides.